Someone who keeps documents in Dropbox and wants to locate, examine, tidy, share, or clean them up without switching away from Claude can do so through a plugin in the Claude plugin marketplace. The same connection covers saving generated content into the account and making sharing links. That plugin is called Dropbox, and it works by connecting Claude directly to the user's own Dropbox account.